**Design note: content inspection in a gateway that serves Claude Code**

**Decision.** The inspection stage reads Claude Code traffic and forwards it unmodified in both directions.

**Request pairing.** Claude Code couples new body fields with beta headers. Stripping a header while passing the body, or forwarding an Anthropic-format body to an upstream with a different schema, yields `400` errors. Rewriting or redacting bodies breaks the pairing in the same way.

**Auto mode review.** Server-side classifier review in auto mode is requested by an `anthropic-beta` value, currently `dangerous-tool-use-2026-09-03`, paired with the `safeguards` body field. The review returns in the response's `safeguard_results` field. The gateway forwards the header and field unchanged. If it allows beta values by name, it allows this value and still forwards the field. Responses and streaming events go back untouched, including `safeguard_results` and tool-use IDs.

**Limits of the fallback.** Claude Code can switch to its own classifier requests when the pair or the results are removed, tool-use IDs are rewritten, or a `400` names the value or field. That fallback ends on February 16, 2027, in Claude Code v2.1.345 or later. From v2.1.319, `ANTHROPIC_BASE_URL` sessions with feature-flag fetching turned off by a variable can already lack it. Cut-short or unreadable responses end in denials with no verdict.

**Prompt caching.** This feature has no beta pairing. Claude Code puts `cache_control` markers on `system` blocks and `messages` entries, including `role: "system"` entries appended mid-conversation. The gateway preserves every marker and keeps block-form `system` and message content as blocks instead of plain strings. Otherwise no error appears, and each turn bills as uncached input, showing high `input_tokens` with little or no cache activity in `usage`.